At a university's IT help desk, a technician often needs to look up a person's account, find people by some attribute, or see who belongs to a group. She would like to ask Claude these things directly. The Natoma plugin in the Claude marketplace, which its listing says connects Claude to internal tools, enterprise apps and data, includes seven user and group tools:

```
Get_user
find_users_by_attribute
list_users
get_user_last_location
list_groups
get_group
list_group_users
```

Four of them concern users: Get_user (spelled with a capital G in the listing), find_users_by_attribute, list_users and get_user_last_location. The other three, list_groups, get_group and list_group_users, concern groups, and the last matches her question about membership. She can add Natoma from claude.com/marketplace/plugins/natoma with the "Add to Claude" link.